**Q: I assumed the CSV from the Claude admin console only shows activity, with no cost data. Do I have to work out the spend myself?**

That assumption is mistaken: the exports do carry spend. The CSV exports of Team and Enterprise plan usage, downloaded from the usage analytics dashboard in the Claude admin console, include both per-seat spend and per-surface spend. An administrator tracking Claude for M365 (Claude for Excel, PowerPoint, Word, and Outlook) can therefore see costs by seat and by surface in the downloaded file.

The exports apply to users who sign in directly with their Claude accounts. When the add-ins connect through Amazon Bedrock, Google Cloud Vertex AI, Microsoft Foundry, or an LLM gateway, spend is tracked in your cloud provider's billing console and your gateway's logging instead.